**`Anthropic::Errors` and `Anthropic\Core\Exceptions`**

`Anthropic::Errors::*` is the dedicated namespace for exception classes in the Claude API Ruby SDK, and `Anthropic\Core\Exceptions\*` plays the same role in the PHP SDK. Code in these languages refers to an exception through its errors namespace. The bare Ruby form `Anthropic::RateLimitError` is wrong. The correct names for the HTTP 429 classes are shown below.

```ruby
Anthropic::Errors::RateLimitError
```

```php
Anthropic\Core\Exceptions\RateLimitException
```